**Q: Can I use something short and memorable as the MCP Inspector's secrets passphrase? I figured scrypt makes brute force slow anyway.**

A weak passphrase won't protect the file. MCP Inspector v2 does stretch the key with scrypt, a key-derivation function, but it keeps the scrypt cost low because the derivation runs on each save. Anyone who gets hold of the encrypted secrets file can therefore guess passphrases offline, and quickly.

The encryption guards a leaked file only when the key is high-entropy and hasn't leaked with it. Use a generated key rather than a memorable phrase, and supply it through `MCP_INSPECTOR_SECRET_KEY_FILE`.